On a log scale, a bar gets zero height when its value is the same as the axis minimum. The fix described in the graphing skill of Anthropic's claude-tag-data-viz plugin (repository anthropics/claude-tag-plugins) is a lower bound set one decade down. Claude can obtain that bound from the skill's chartkit module through the helper with this signature:

```python
log_floor(values)
```